**Giving an SDK agent the Claude Code CLI's own instructions**

An agent built with the Claude Agent SDK can run on the same system prompt as the Claude Code CLI, including its guidance on using tools and its security and safety rules. A developer requests it through the options of a `query()` call, setting the prompt's type to `"preset"` and naming the preset `claude_code`. Python and TypeScript spell the option as follows:

```python
options=ClaudeAgentOptions(
    system_prompt={"type": "preset", "preset": "claude_code"},
)
```

```typescript
options: {
  systemPrompt: { type: "preset", preset: "claude_code" }
}
```